**`list_manual_runs` and `get_manual_run` in TestDino**

`list_manual_runs` and `get_manual_run` are two of TestDino's manual-run tools, used by the `testdino-manual-runs` skill in the TestDino plugin. `list_manual_runs` is for discovery: it finds manual execution runs by name, state, release, environment or tags. `get_manual_run` works on a single run and inspects that run's metadata and rollup stats. In the skill's preferred flow the listing tool is step 2 and the inspection tool is step 3.